# Decision guide: should an ad budget move?

This guide arranges three warnings from `small-business/skills/ad-manager/reference/gotchas.md` as questions. The file belongs to the ad-manager skill in Anthropic's Small Business plugin (GitHub repository `anthropics/knowledge-work-plugins`). It lists failure modes that waste an owner's ad budget, each with a real dollar cost, which is its stated reason for gating execution tightly.

**Is the campaign set up to be measured?** If it has no conversion event, meaning nothing tracks results, the skill advises against grading it. A judgment built on clicks is a confident verdict about nothing, and it still moves budget. In the file's sample, a campaign with USD 400 spent, 2,400 clicks and zero conversion tracking gets no verdict. The cheapest clicks in an account usually mean the cheapest attention. The recommendation is to add a conversion event, then give the campaign 30 days.

**Is the change only a week or two old?** Two weeks is not a trend, according to the skill, because small accounts swing hard week to week. It puts half of all "the ads stopped working" panics down to normal variance, and says that reacting destroys the platform's learning and leaves results worse.

**Are spend and cost per result both rising?** That pattern signals a saturating channel whose audience is running out. The skill ranks "It's working, spend more" as the most expensive wrong call in paid ads. Its sample response, for a cost per lead that went from USD 43 to USD 54, avoids doubling and follows these terms:

- Raise the budget 20% at most.
- Watch cost per lead for two weeks.
- Raise again if it holds under USD 60.
- Switch to new creative rather than new budget if it crosses USD 65.

Those thresholds are sample figures for one example account.